**A conversation the evening a response went out**

Priya and Tom review Safety Cases, the requests to investigate messages that Anthropic sends under Enterprise Frontier Safeguards (beta). Their team answers each one by writing a JSON response file to `review-responses/` in its Case bucket.

**Priya:** I uploaded my response three hours ago, and `status.type` in the Safety Case file hasn't moved from `open`. Should I escalate?

**Tom:** Not yet. Anthropic looks at `review-responses/` on a schedule, so give it a day. Three hours of `open` tells you nothing.

**Priya:** Today is the seventh calendar day, though. What if the check runs tomorrow?

**Tom:** The time you wrote the file is what matters. A valid file written within the 7 calendar days counts, even when Anthropic reads it after they end.

**Priya:** You said "valid." Would Anthropic tell me if it weren't?

**Tom:** No, there's no message for an invalid file. The sign is `status.type` still reading `open` a full day after the upload. At that point you go through the validity rules and replace the file. How did you save it?

**Priya:** With Windows PowerShell 5.1.

**Tom:** Then look at it now instead of waiting. PowerShell 5.1 adds a byte order mark, and that makes the file invalid. Anthropic treats it as if you never responded.

**Priya:** So I save it again without the mark and overwrite the file?

**Tom:** Yes. You can replace the file until Anthropic reads a valid response, and the Safety Case is still open. Do it tonight, so the valid version is written inside the 7 days.